# Questions and answers: Claude projects by plan

**Do I have to pay to use projects?**
No. Projects are open to all Claude users, free accounts included. A free user can create up to five of them.

**What happens when I upload a lot of material to a project?**
On a paid plan, Claude watches for project knowledge (the documents, text files and code snippets uploaded to the project) nearing the context window limit. At that point it automatically turns on RAG mode, short for retrieval augmented generation, which increases the project's capacity. This expansion is a paid-plan feature.

**Which plans let me share a project with coworkers?**
Team and Enterprise plans let you share projects with other users in your organization. There is one exception: an admin can turn off project sharing, and in that case you cannot share.

**Why am I being asked for tag values when I create a project?**
You are on an Enterprise plan and your organization requires project tags, a beta feature used to track spend by cost code. Fill in a value for each required tag during creation.

**Are those tags private?**
They are not. Every user in your organization can see tag names and values, so leave sensitive information out of them.

| Capability | Plans |
|---|---|
| Create projects | All plans (five at most on free accounts) |
| Automatic RAG mode | Paid plans |
| Project sharing | Team and Enterprise, unless the admin turned it off |
| Project tags (beta) | Enterprise |